A front-end lead named Tomás is writing a TypeScript helper that builds React components on request. He wants it to start from the same instructions as the Claude Code CLI and also to have the house rules his team wrote in the repository's CLAUDE.md, the file that gives Claude persistent project context.

The Claude Agent SDK covers this with two separate options. The `claude_code` preset supplies Claude Code's coding-agent system prompt, and `settingSources: ["project"]` loads the project-level CLAUDE.md. Setting sources, not the preset, control whether CLAUDE.md loads.

```typescript
import { query } from "@anthropic-ai/claude-agent-sdk";

const messages = [];

for await (const message of query({
  prompt: "Add a new React component for user profiles",
  options: {
    systemPrompt: { type: "preset", preset: "claude_code" },
    settingSources: ["project"]
  }
})) {
  messages.push(message);
}
```

The `for await` loop collects each message that the SDK streams while Claude works.